**How Claude Code subagents treat messages from their launching agent**

Subagents in Claude Code, since version 2.1.198, treat a message from the agent that launched them as normal task direction. There is a limit on what such a message can do: an agent's message is still never treated as the user's approval. The launching agent can therefore steer the subagent's work, but it cannot stand in for the user when approval is required.